**Why Claude ignores the app tools of a locally served MCP App**

A developer who runs an MCP server locally, for example through the Claude Desktop configuration file, won't see Claude call the app tools registered in that server's MCP App view (the rendered UI of the app). Views from local servers are out of reach for these calls. For Claude to use tools such as an `add_item` action in a shopping list, the view has to come from a remote connector. For testing, add the server to Claude as a custom connector and use Claude on the web.